**Q: I keep pasting chunks of my Google Doc into Claude and then pasting the rewrite back. Is there a way to skip that loop?**

Yes. Claude for Google Workspace is an extension, currently in beta, that adds a Claude sidebar to Google Docs, Google Sheets, and Google Slides. Claude reads the file you have open and edits it directly, which removes the copy-and-paste round trip. From the sidebar you can draft new content, analyze what is already there, restructure it, or restyle it, and the changes land in the file itself. The beta is open to Pro, Max, Ultra, Team, and Enterprise plans, and your Google account must be allowed to install Google Workspace Marketplace apps.